`model_group` is the group type under which several Claude model versions share a single set of limits in the Rate Limits API, part of the Admin API. Its `models` list contains every model ID and alias counted against those limits, so searching the lists shows where any model string belongs. In one example response, the group labeled `Claude Opus 4.x` lists `claude-opus-4-5`, `claude-opus-4-5-20251101`, `claude-opus-4-6`, `claude-opus-4-7` and `claude-opus-4-8`. Groups of other types have `models` set to `null` and no `display_name`.